A developer who needs an application to accept text in one language and answer in another can rely on Claude for most world languages written in standard Unicode characters. That coverage applies in both directions, to what Claude processes and to what it generates. Performance across languages is especially strong on zero-shot tasks, meaning tasks given without example answers. On Claude Platform this ability is called multilingual support, its status is stable, and every Claude model has it.